# Design note: tracking MCP deprecations in a shared library

**Context.** Our internal library wraps Model Context Protocol (MCP) client and server code and targets specification revision `2026-07-28`. Three of its modules touch features in the Deprecated state, which the specification still includes but has scheduled for removal.

**Where status comes from.** The MCP specification publishes a Deprecated Features registry of everything currently Deprecated under the feature lifecycle and deprecation policy (SEP-2596). We use it as an overview. Because the registry is a derived view, our tickets cite the per-feature deprecation notices and changelog entries, which are the normative records.

**Registration module.** It implements Dynamic Client Registration, which PR #2858 deprecated in revision `2026-07-28`. We will migrate to Client ID Metadata Documents. The earliest removal, when the feature becomes eligible to be removed, is the first revision released on or after 2027-07-28.

**Logging module.** It relies on MCP Logging, deprecated in the same `2026-07-28` revision, in this case by SEP-2577. Its earliest removal is also the first revision released on or after 2027-07-28. Servers on stdio transports will log to `stderr`, and observability will move to OpenTelemetry.

**Sampling helper.** Its default is currently this:

```
includeContext: "thisServer"
```

That value and `"allServers"` have been deprecated since revision `2025-11-25`. The two acceptable replacements are omitting `includeContext` or setting it to `"none"`, and we chose to omit it. No separate date applies to these values, because their earliest removal follows that of Sampling, the feature they belong to, under SEP-2577.